Searching the codebase of a podcast transcription-cleanup tool, a newly hired engineer finds two strings: the web service uses `claude-haiku-4-5`, while a nightly script uses `claude-haiku-4-5-20251001`. She opens a ticket, worried that episodes are being processed by two different models.

On the Claude API, both strings lead to Claude Haiku 4.5. The dated one is a pinned snapshot ID. The shorter one is a convenience alias, a name that resolves to a snapshot, and `claude-haiku-4-5` resolves to `claude-haiku-4-5-20251001`. The web service and the nightly script therefore reach the same snapshot.

For her onboarding notes, the Model IDs and versioning page of the Claude Platform documentation explains how model IDs, aliases and pinned snapshots work:

https://platform.claude.com/docs/en/about-claude/models/model-ids-and-versions

Other platforms may use other forms. Claude Models on Google Cloud (Google managed), for instance, writes the ID as `claude-haiku-4-5@20251001`.